**I add up the figures from every `session.usage` event to get the cost of a Claude Managed Agents session, and the total looks far too high. Why?**

Each `session.usage` event is a snapshot of cumulative values: the session's usage so far and its tracked list cost. It is not an increment since the previous event. Summing the snapshots counts earlier consumption again and again. Keep the most recent snapshot as the running total, replacing the stored value whenever a new one arrives.

This event is the one to read for what a session has consumed, and it should have its own handler. Errors that occur during processing are reported separately, through `session.error`.